**Reading, changing or archiving one federation rule**

Archiving a federation rule in the Claude API takes a `POST` to the rule's `/archive` sub-path, an operation called Archive Federation Rule:

```
POST /v1/organizations/federation_rules/{federation_rule_id}/archive
```

Without that suffix, the path `/v1/organizations/federation_rules/{federation_rule_id}` serves two other operations: `GET` retrieves the rule (Get Federation Rule) and `POST` updates it (Update Federation Rule). These calls need an `org:admin`-scoped OAuth access token, obtained with `ant auth login --scope org:admin` or through a workload identity federation rule, and none of them takes an Admin API key.